The LFA MCP Server, which the LSEG Financial Analytics Plugin connects to for LSEG financial data and analytics, includes six domains for pricing, curves and volatility. Bond Pricing gives bond and bond future valuation. FX Pricing gives spot and forward rates. Curves covers interest rate, credit, inflation and FX forward curves. Swaps offers interest rate swap pricing, Options offers option valuation with full Greeks, and Volatility supplies FX and equity implied volatility surfaces.